An office manager uses a scheduling agent that proposes meeting bookings for her approval. When she rejects one because the large room is reserved on Fridays, the developer wants the agent to learn that reason along with the refusal.

Claude Managed Agents carries the reason inside the `user.tool_confirmation` event, which answers a tool call waiting for permission. Its `result` field is either `'allow'` or `'deny'`. The optional `deny_message` field goes only with `result: 'deny'`, and its text is surfaced back to the agent to tell the model why the call was denied.

Using the TypeScript SDK, with `event` as the pending tool-use event:

```ts
await client.beta.sessions.events.send(session.id, {
  events: [{
    type: 'user.tool_confirmation',
    tool_use_id: event.id,
    result: 'deny',
    deny_message: 'The large room is reserved on Fridays.',
  }],
})
```

An approval is sent with `result: 'allow'` and no `deny_message`.